**Q: Quick overview, please: what's the sequence for setting up the token issuer for agent identity in self-hosted Claude Managed Agents, and is it safe to redo from the top?**

The issuer setup, which lets MCP servers and gateways (the receivers) verify your agents' signed tokens, has six steps in this order:

1. Choose the issuer URL.
2. Create the signing key.
3. Publish the public keys.
4. Give the server the key.
5. Change the settings file.
6. Restart the server.

Redoing it from the top isn't safe. Running steps 2 and 3 a second time can overwrite your existing key and publish a different one. Receivers then refuse the tokens from your servers.